**Q: If we use Claude through Microsoft Foundry, where do the charges show up? I handle our expenses and want to know what to look for.**

Look at your Azure invoice. Usage of Claude in Microsoft Foundry appears there alongside your other services. Anthropic calls this arrangement "consolidated billing" and says it simplifies expense management. It is part of the broader design of Claude in Microsoft Foundry, which uses the Azure billing, authentication and governance that a customer already has. For customers who hold a Microsoft Azure commitment, the same usage also counts toward their Microsoft Azure Consumption Commitment (MACC).